Contacts, company data and org documents each have tools named for them in one Claude marketplace plugin for AI usability testing. The contact tools are `contact_list` and `contact_detail`, and the other two are `company_data` and `org_documents`. A tool called `ping` is provided as well. The plugin that offers all five is TheySaid.